**Q: How can I tell whether the "required ordering" in an Early Reachability Audit report came from an actual spec or was inferred?**

Check the label. The completion checklist for this stage of the Claude Security plugin's attack-surface-analysis skill requires every required ordering, meaning the rule for when a message may be processed, to be recorded with its basis: a spec section, a remembered quote or an intent source. Each one also carries one of four labels: spec-verified, spec-recalled, code-reconstructed or unconstrained. The implementation side is documented too. The same checklist item requires the authentication boundary locations, where a peer's identity is established, and the implemented state machine to be recorded with file:line, so you can open the code and check them yourself.